Claude Platform on AWS states its model support for Enterprise Frontier Safeguards (EFS) for customer traffic in two words: "All models". EFS lets a company's eligible customers use Claude with safety data kept in a bucket that the company or the customer holds. The other four platforms name their models one by one: the Claude API, Amazon Bedrock (bedrock-runtime), and the Anthropic managed and Google managed versions of Claude Models on Google Cloud. Support on Claude Platform on AWS is in beta and uses the Messages API.